Driving schools subscribe to a lesson-feedback product that sends every request to Claude through the vendor's code. The vendor's developer keeps a side table that notes which school triggered which call, and she would prefer that the requests themselves be tied to each school.

User profiles are the fit: her code creates user profiles and attributes requests for the end customers who use Claude through her product. The `claude-api` skill, an Agent Skill that gives Claude current Claude API reference material, has a subcommand that changes the code to do this. She runs it in Claude Code:

```text
/claude-api user-profiles
```

The version matters. `user-profiles` belongs to the skill as bundled with the latest version of Claude Code, so she should update Claude Code first if hers is older.